Last week a support lead, Hana, saw complaint numbers jump and only learned two days later that engineers had been discussing the cause in a channel she never reads. Her notifications show mentions, and her dashboard shows numbers, but nothing joins the two.

A daily briefing built in Cowork, a workspace in Claude, addresses this gap. In Cowork, Claude connects to messaging tools, task tools and dashboards at the same time. It reads full conversation histories, surfaces discussions that Hana was not part of, and ties metrics to the threads behind them.

Hana connects her sources, then asks for a morning briefing and describes the structure she wants and what counts as urgent. Claude pulls what matters into a single briefing, where a rising complaint count can appear next to the conversation that relates to it.